# Briefing: The Waypoints Folder After Protocol Concatenation

**Subject.** This briefing covers Step 5 (Concatenate Final Protocol) of the clinical-trial-protocol skill in the anthropics/healthcare GitHub repository. The skill is meant for clinical researchers, regulatory affairs professionals and protocol writers, and it stores its work as files, called waypoints, under `waypoints/`.

**What the step does not do.** No content generation occurs in Step 5. The wording of the protocol comes entirely from Steps 2, 3 and 4, and Step 5 merely joins what those steps wrote.

**What changes.** Two metadata files are edited. `waypoints/02_protocol_metadata.json` gains the path of the final file and a record that step 5 is complete. `waypoints/intervention_metadata.json` likewise has step 5 marked as complete.

**What stays.** The files being combined are preserved. Sections 1-6 remain in `waypoints/02_protocol_foundation.md`, Sections 7-8 in `waypoints/03_protocol_intervention.md`, and Sections 9-12 in `waypoints/04_protocol_operations.md`.

**What to hand over.** The concatenated file, `waypoints/protocol_complete.md`, is the final deliverable, and its format is markdown. The skill's own notes describe the protocol as production-ready markdown that suits version control.

**Caution for reviewers.** The updated `02_protocol_metadata.json` carries notes that qualify the document's status: "DRAFT for planning purposes", "Requires biostatistician review", "Requires clinical expert review", "Requires IRB approval" and "Requires FDA feedback". These notes are written in the same update that sets `protocol_status` to `"complete"`. The skill's README adds that generated protocols do not substitute for professional biostatistician review, FDA Pre-Submission meetings or legal review.